**Q: New to this. What's the minimum Terraform config to get Anthropic's provider set up against the Claude API?**

You need three blocks: the provider requirement, a variable for your organization ID, and the provider configuration that reads it.

```hcl
terraform {
  required_providers {
    anthropic = {
      source  = "anthropics/anthropic"
      version = "~> 0.3.0" # replace with the newest minor version on the Registry
    }
  }
}

variable "organization_id" {
  type = string
}

provider "anthropic" {
  organization_id = var.organization_id
}
```

The `required_providers` entry tells Terraform to use the official `anthropics/anthropic` provider, which is in beta, and pins it to a minor version. On the Claude API `organization_id` is required, and you supply its value through the environment variable `TF_VAR_organization_id`. This form is for the Claude API specifically. The AWS, Google Cloud and Amazon Bedrock platforms use a `platform` argument and don't take `organization_id`.